# How to test a branch of a public GitHub marketplace before merging it

Suppose a Claude Enterprise team keeps its plugin marketplace in a public GitHub repository and wants to know what a synchronization would do with the `release-candidate` branch. The Plugins API answers this with `POST /v1/organizations/plugin_marketplaces/validate_repository`, which neither connects nor stores anything. Private repositories and those on other hosts go to the sibling endpoint, `POST /v1/organizations/plugin_marketplaces/validate_archive`, as an uploaded `.zip`.

First, build the JSON body. `repository_url` is required and must be the `https://` URL of a public github.com repository. `ref` is optional and takes a branch name or a full 40-character commit SHA. Leaving it out, or sending `null`, selects the branch a synchronization would read, usually the default branch.

```python
client = anthropic.Anthropic()

report = client.organization.plugin_marketplaces.validate_repository(
    repository_url="https://github.com/example-org/claude-plugins",
    ref="release-candidate",
)
print(report.valid, report.ref, report.commit_sha)
```

Before running this Python SDK call, set the client timeout well above 120 seconds, since a validation may run that long.

Next, read the result from the body. A successful HTTP response says nothing about the content: even an unreadable repository produces a successful request with `valid: false`. `valid` is `true` when `marketplace.json`, the file that declares the plugins, is well-formed and `plugin_errors` is empty. Each `plugin_errors` entry (`name`, `error`, `error_code`) is a plugin that synchronization would skip. Entries in `plugin_warnings` leave `valid` unaffected.

Finally, keep `commit_sha`, the commit that was validated. Here `ref` comes back as `release-candidate`; it would be `null` had you passed a SHA, or named no branch and let the default branch be read.